Token custody for a Claude Enterprise MCP tunnel rests with the organization. There are two kinds of token: the connect token, which authenticates the tunnel client's outbound connection, and the setup token. The organization secures both with its own secrets-management controls and replaces the connect token in time. When a compromise is suspected, the organization is responsible for notifying its Anthropic account team.